**How do I see all the versions of one Managed Agent through the API?**

*I've got an agent on the Claude API and I want its version history. Which call gives me that?*

Use List Agent Versions, a beta endpoint in the Managed Agents part of the Claude API. It is a GET request, and the agent's ID sits in the middle of the path:

```
GET /v1/agents/{agent_id}/versions
```

Each call covers a single agent, the one named by `agent_id`. The versions come back in the `data` array of the response. The documented example request sends the header `anthropic-beta: managed-agents-2026-04-01` along with `anthropic-version: 2026-10-21`.